The owner of a tailoring shop has just agreed, on Claude's approval screen, to cover the Claude usage of a measurement-notes app. The app's server tries to trade the returned code for tokens and receives `unauthorized_client`. The developer starts drafting an apology asking the tailor to do it all over.

A second approval may be unnecessary. In Claude Platform OAuth linked billing (beta), this refusal leaves the authorization code unspent, and the code lasts 5 minutes. Open the app's setup in the Claude Console and confirm three things:

1. The app has an operator service account, the account that it authenticates as.
2. It has a default workspace that isn't archived.
3. The operator service account is a member of that workspace. The built-in workspace named **Default** is one example to choose.

Fix what's missing, then exchange the same code again.